After a new model comes out, a product manager at a logistics software company is asked by her director whether it would make their shipment-tracking agent better. She tries a few requests, cannot say for sure, and wonders whether her team is unusually behind.

By Anthropic's account, her position is the common one. In describing its on-demand webinar "Evals for AI Agents: How Product Builders Get the Most Out of Every New Model", Anthropic writes: "Most teams shipping AI agents can't tell whether a new model actually improves their product." Anthropic locates the difficulty in the products themselves, which are now multi-step agents and no longer single prompts. The webinar, presented by Anthropic's Applied AI team, takes up her question directly: one of its listed topics is how to decide quickly whether a new model release is worth adopting for a product.